**Q: I've been nervous about rerunning `/law-student:study-plan` because I assume it wipes my old plan and starts from zero. Does it?**

No. The `study-plan` skill in the Law Student plugin of Anthropic's anthropics/claude-for-legal repository loads an existing `study-plan.yaml` if there is one, and its instruction for that file is "extend, don't overwrite." It also draws on your profile, which sits in the same folder:

```
~/.claude/plugins/config/claude-for-legal/law-student/CLAUDE.md
~/.claude/plugins/config/claude-for-legal/law-student/study-plan.yaml
```

From `CLAUDE.md` the skill reads your bar jurisdiction, exam format, bar date, current classes (for non-bar use), weak subjects for the MBE and for essays, prep course, and target study hours per day.